Taking a User out of an RBAC Group from a shell involves a group ID, a user ID and an API key. With those values in `$RBAC_GROUP_ID`, `$USER_ID` and `$ANTHROPIC_API_KEY`, one curl command with `-X DELETE` does the job on the Claude API:

```bash
curl https://api.anthropic.com/v1/organizations/rbac_groups/$RBAC_GROUP_ID/members/$USER_ID \
    -X DELETE \
    -H 'anthropic-version: 2026-10-21' \
    -H "Authorization: Bearer $ANTHROPIC_API_KEY"
```

This request hits the Remove RBAC Group Member endpoint. The organization must be on Claude Enterprise, and the group must not have source type `"scim"`, since the API cannot modify membership of identity-provider groups.